**Q: For Claude Code GitHub Actions on Microsoft Foundry, where does the endpoint URL go? I can't spot a field for it.**

You supply the Foundry resource name instead, in the `ANTHROPIC_FOUNDRY_RESOURCE` environment variable, and Claude Code builds the endpoint URL from it. Before that, `azure/login@v2` signs in using three repository secrets, and `use_foundry: "true"` tells the action to use Foundry:

```yaml
- name: Authenticate to Azure
  uses: azure/login@v2
  with:
    client-id: ${{ secrets.AZURE_CLIENT_ID }}
    tenant-id: ${{ secrets.AZURE_TENANT_ID }}
    subscription-id: ${{ secrets.AZURE_SUBSCRIPTION_ID }}

- uses: anthropics/claude-code-action@v1
  with:
    github_token: ${{ steps.app-token.outputs.token }}
    use_foundry: "true"
    claude_args: '--model claude-sonnet-5'
  env:
    ANTHROPIC_FOUNDRY_RESOURCE: your-resource-name
```

Replace `your-resource-name` with your own. The model ID must match a Claude deployment in that resource. The `github_token` value comes from an earlier `app-token` step for a custom GitHub App.